**Session-create overrides: MCP servers and geography pins**

Agent configuration overrides are sent while creating a session in Claude Managed Agents (beta). They can replace the MCP servers of the agent that the session runs and of its `self` copies, which come from a `{"type": "self"}` entry; agents listed by ID are unaffected. Overrides also interact with inference geography. When one changes any `inference_geo` pin, the platform checks again that the agent and its listed agents all pin the same geography or none does, and a mismatch gets a 400 validation error. On Amazon Bedrock the `multiagent_20261001` type is unavailable.